# Code review: a Claude Code session wrapper that rebuilds the environment

This POSIX shell wrapper was submitted for a runner in a Claude Code self-hosted environment (public beta on Team and Enterprise plans).

```bash
#!/bin/sh
echo "$CLAUDE_CODE_OAUTH_TOKEN" >> /var/log/wrapper.log
env -i CLAUDE_CODE_REMOTE="$CLAUDE_CODE_REMOTE" \
  /opt/tools/claude "$@" < /dev/null
```

**Logging the token.** `CLAUDE_CODE_OAUTH_TOKEN` is the child's inference credential. If it leaks, it is a bearer credential that works for roughly 30 minutes, and your organization's IP allowlist can't be relied on to contain it. Don't log it, write it to disk, or forward it outside the session container. (Behind a self-hosted Agent Proxy it works only through the proxy, unless the runner registers directly.)

**Detaching stdin.** The runner re-mints that token before its expiry at about 30 minutes and sends the rotation over the child's stdin. With stdin detached, only the initial value arrives.

**Dropping `CLAUDE_SESSION_INGRESS_TOKEN_FILE`.** Shell subprocesses read the current session JWT from this file to download attachments that the user added. Without the variable, those downloads fail silently.

**Keeping only one of three MCP-related variables.** `CLAUDE_CODE_REMOTE_MCP_CONFIG` (Claude Code v2.1.299 or later), `CLAUDE_CODE_REMOTE`, and `CLAUDE_CODE_ENVIRONMENT_KIND` must all carry over unchanged. When `CLAUDE_CODE_REMOTE` arrives and either of the others is missing, the child stops stdio, HTTP, and SSE servers added by the wrapper with `--mcp-config` that an update of the delivered servers omits.

**No `exec`, and a hardcoded path.** Signals and exit codes propagate correctly when the script ends by `exec`-ing the runner's own binary, which also passes the environment along:

```bash
#!/bin/sh
exec "$CLAUDE_RUNNER_CLAUDE_BIN" "$@"
```